**Q: How can I rein in what a Claude Code cloud session does on my machine after I connect it through Claude Desktop?**

Start with deny rules. Add them to `~/.claude/settings.json` on the connected computer itself. If that computer runs macOS or Linux, also turn on the sandbox for shell commands.

Windows is different: commands there run without a sandbox, which leaves the deny rules as the control to set up. These limits are worth configuring before you select **Allow** on the folder request, because Claude can reach files outside the folder it starts in, and in auto mode it runs commands and edits files without asking first.